**Q: I run the LLM gateway that our Claude Code traffic goes through. Can I tell from a request which Claude Code app sent it? And can that be switched off?**

Yes to both. Claude Code 2.1.346 (December 11, 2026) added `cc_entrypoint`, the name of the Claude Code app in use, to `metadata.user_id` in requests that go through an LLM gateway. Look inside `metadata.user_id` on the requests that your gateway receives to find it. To have Claude Code leave `cc_entrypoint` out, set this variable:

```
CLAUDE_CODE_ATTRIBUTION_HEADER=0
```

The addition was made for requests sent through an LLM gateway, which is the setup you describe.